**Risk detection charges: which invoice?**

*Self-hosted Claude Managed Agents. Looking for the review charges. Where do they land?*

Look at the bill from your server's inference provider, meaning the provider through which your self-hosted server calls Claude models. Risk detection works by reviewing agent sessions, and every review is a call to Claude Haiku 5.5 sent through that provider. The provider then bills you for those calls.

If you want the model's rates on the Claude API, look up Claude Haiku 5.5 in Anthropic's model pricing. For the cost of the most recent finished check, an administrator can open the **Risk detection** page.